A verification loop is a repeating cycle in which an AI agent checks its own work and fixes what fails before moving on. The checking can consist of running tests, linters or custom checks. In Claude Code, verification loops can be packaged as skills, which are markdown instruction files. Every session then applies the same checks automatically, instead of relying on a human to remember them.